**Q: I hate outlining and I need a day off now and then or I fall apart. Will the study planner in Anthropic's claude-for-legal Law Student plugin work around that?**

It's written to. The `study-plan` skill asks for your preferred study methods as a multi-select from MBE practice, essays, flashcards, outlining, drilling and re-reading, and it weights the schedule toward the methods you say you'll actually do. It also asks how many days off you want per week. The skill's stated view is that rest days matter: "Plans that schedule 7/7 days fail in week 3." That fits its broader warning that "Over-ambitious plans fail," which is why it also checks your weekly hours against your life constraints.